**`{type: "any"}` and `{type: "tool", ...}` need replacing on Claude Fable 5.2**

`{type: "any"}` and `{type: "tool", ...}` are the forced forms of `tool_choice`. Claude Fable 5 accepts them, and Claude Fable 5.2 answers them with a 400 error. One replacement combines an explicit instruction with these two settings, the second placed on the tool so that calls match its schema:

```text
tool_choice: {type: "auto"}
strict: true
```

The other replacement is JSON outputs. Neither strict tool use nor JSON outputs is available for Claude Fable 5.2 in organizations with customer-managed encryption keys. Those organizations keep `{type: "auto"}` and the instruction, then validate tool input in code.